Different types of document analysis call for different prompts, and Hebbia wanted the optimal one produced automatically for each task. Its method is to write prompts whose output is other prompts, a practice called meta-prompting. According to Divya Mehta, Product Manager at Hebbia, every part of this work runs on Claude Sonnet. Anthropic's Hebbia case study, where she said so, does not specify which Sonnet version.